A saved linking attempt in Anthropic's Verification Portal begins at a specific moment: when you click **I've granted access** after the setup in your cloud has finished. The portal keeps the attempt from then on. It does so only in the browser where you clicked, so another browser won't have the attempt for that AWS account, Google Cloud project, or Azure subscription.